**Does granting Claude Code cover fast mode and Claude Security?**

*Setting up a developer role in Claude Enterprise. I assumed these were all one permission.*

A custom role on a Claude Enterprise plan lists them as three capabilities, each of which the role can grant or restrict:

- **Claude Code** provides access to Claude Code.
- **Fast mode** provides access to faster model options for Claude Code.
- **Claude Security** lets members find and fix security vulnerabilities in code with Claude.

One dependency matters for your developer role: when the separate Claude Code cloud sessions capability is off, members can't start fixes in Claude Security. Organization-level toggles still come first, so a feature disabled there can't be granted by the role.